**Uploaded versus Git-synchronized plugins**

Plugins reach a Claude Enterprise marketplace, the container that holds them, by one of two routes. On the first, the owner connects a Git repository and the plugins are synchronized from it; such a marketplace has `github`, `gitlab` or `public_git` as its source. On the second, someone uploads the plugins, working in claude.ai or calling the Plugins API if it is an organization marketplace. A marketplace filled by upload has the source `manual`.